Every chief information officer (CIO) and chief information security officer (CISO) that Quantium talks to is asking about one product, according to the company's executive Justin Spratt. That product is Claude Cowork, which offers agentic capabilities for non-technical knowledge work. Spratt called demand for it "enormous" in a customer Q&A that Anthropic held with the Australian AI and data analytics firm.